`--api-key-stdin` is a flag of `ant`, the Claude Platform command-line tool. It overrides the API key for a single run: you pass the flag and pipe the key to the command. The CLI can also read a key from the `ANTHROPIC_API_KEY` environment variable, and `--api-key-stdin` is the way to supply a different one for just that invocation.